Delivering a link, a freebie or a lead magnet (something given out to draw in potential customers) to people who ask for it with a keyword is the job of a comment-to-DM campaign, DM being short for direct message. The trigger is a person commenting or messaging the keyword, and the result is that this person is sent the campaign owner's item. Chatamatic does the sending, according to its plugin listing on the Claude marketplace.